# The Claude Tag row on the Models admin page

A Claude Tag row was added to the Models admin page in the Claude Code 2.1.319 release of November 6, 2026. The row was for Enterprise organizations that have Claude Tag connected. It links to the place where the model defaults for Claude Tag are managed.